**The `pptx` skill in anthropics/skills**

The `pptx` skill, defined in `skills/pptx/SKILL.md` in Anthropic's GitHub repository anthropics/skills, covers any task where a `.pptx` or `.potx` file is input, output or both. That includes creating decks, reading or extracting text, editing existing presentations, combining or splitting slide files, and working with templates, layouts, speaker notes or comments. A skill is a folder of instructions, scripts and resources that Claude loads dynamically. This one's description says to trigger whenever the user mentions "deck," "slides," "presentation," or a `.pptx` or `.potx` filename, regardless of what they plan to do with the content afterward.